**Tracing a generated tool schema back to Go code**

This object schema, with two described integer properties that are both required, is what the Claude Go SDK emits as a tool's `input_schema` (the JSON description of its arguments) for the beta tool runner:

```json
{
  "type": "object",
  "properties": {
    "a": { "type": "integer", "description": "First number" },
    "b": { "type": "integer", "description": "Second number" }
  },
  "required": ["a", "b"]
}
```

Each part traces to the handler's input struct. The names `a` and `b` come from the `json` tags, `integer` from the `int` field type, and the descriptions and required list from the `jsonschema` tags.

```go
type CalculateSumInput struct {
	A int `json:"a" jsonschema:"required,description=First number"`
	B int `json:"b" jsonschema:"required,description=Second number"`
}
```